While scripting a nightly report for a language-tutoring app, an engineer wants each agent ID printed without quotation marks. He adds `--format raw` to a list command in `ant`, the Claude API's command-line tool. Now only one page of results comes back, and his `--transform` path no longer runs against individual items.

He picked the wrong one of two similarly named options. `--format raw` prints the raw JSON bytes of the response body and does not auto-paginate. On a list endpoint, it also points `--transform`, the flag that filters a response by GJSON path, at the pagination envelope, the wrapper around the items, rather than at each item.

Removing quotes is the job of `--raw-output`, which strips JSON quotes from string results the way `jq -r` does. He drops `--format raw` and uses `--raw-output`.